# How to study prompting with the Building with the Claude API course

Two adjacent modules of "Building with the Claude API", a course at academy.claude.com (Claude Academy), deal with prompt quality. Prompt evaluation is about testing prompts, and Prompt engineering techniques is about writing them. The course places evaluation first, and these steps follow that order.

1. Open the course on Claude Academy. Prompt evaluation is the second module, right after Accessing Claude with the API.
2. Take the lesson A typical eval workflow. An eval is an evaluation.
3. Continue with Generating test datasets and then Running the eval.
4. Study both grading lessons, Model based grading and Code based grading, and take the Quiz on prompt evaluation.
5. Move to the third module, Prompt engineering techniques, which opens with a lesson named Prompt engineering.
6. Work through its four technique lessons: Being clear and direct, Being specific, Structure with XML tags, and Providing examples.
7. Finish with the Quiz on prompt engineering techniques.

For practice, pick one prompt from your own project, such as a prompt that summarizes meeting notes, and revisit it after each technique lesson using what the evaluation module taught.

The rest of the course continues from there. Tool use with Claude is next, followed by RAG and Agentic Search, Features of Claude, Model Context Protocol, Anthropic apps (Claude Code and computer use), and Agents and workflows. A Final assessment module ends the course.